# A note to a new teammate about the missing `while` loop

Welcome aboard. You asked why our Claude calendar agent has no loop in it, given that tool use takes several round trips. The loop exists, but the Anthropic Python SDK's tool runner, which lives in the SDK's `beta` namespace, runs it for us.

When you drive tools yourself with `client.messages.create`, five jobs are yours: send the request, inspect `stop_reason` (the response field that equals `"tool_use"` when Claude wants a tool), execute the tools, append what they returned, and go around again. The runner performs all five. It also wraps tool errors, formats results and manages the conversation history internally.

This is the call:

```python
final_message = client.beta.messages.tool_runner(
    model="claude-opus-5-6",
    max_tokens=1024,
    tools=[create_calendar_event, list_calendar_events],
    messages=[{"role": "user", "content": "Check what I have on Monday, March 30, 2026, then schedule a one-hour planning session that day that avoids any conflicts."}],
).until_done()

for block in final_message.content:
    if block.type == "text":
        print(block.text)
```

The two names in `tools` are Python functions decorated with `@beta_tool`. Note the path: it is `client.beta.messages`, not `client.messages`. The `.until_done()` at the end gives you the final message, and the answer sits in whichever `content` blocks have `type` equal to `"text"`.

You may wonder whether dropping the loop changed the result. In Anthropic's tutorial for this two-tool agent, `claude-opus-5-6` produces the same output either way: it finds the existing meeting from 2pm to 3pm and books the planning session for 10am to 11am. What changes is the program. It has roughly half as many lines, and each tool's schema sits beside the code that implements it.